`\Anthropic\Beta\Messages\BetaToolUseBlock` identifies a tool call in a message from the beta tool runner in the Claude API's PHP SDK. To customize results, the loop builds one `tool_result` array per such block and pushes the assistant message with them. `$searchDocuments` is the tool passed to `$runner`.

```php
foreach ($runner as $message) {
    $toolResults = [];
    foreach ($message->content as $block) {
        if ($block instanceof \Anthropic\Beta\Messages\BetaToolUseBlock) {
            $toolResults[] = [
                'type' => 'tool_result',
                'tool_use_id' => $block->id,
                'content' => $searchDocuments->run($block->input),
                'cache_control' => ['type' => 'ephemeral'],
            ];
        }
    }

    if ($toolResults !== []) {
        $runner->pushMessages(
            ['role' => 'assistant', 'content' => $message->content],
            ['role' => 'user', 'content' => $toolResults],
        );
    }
}
```